Looking only at scores, a developer reviewing a Claude app eval cannot tell whether a zero came from a refusal, a harness or serving error, a timeout, or a genuine failure. Each of those causes needs its own handling. The runner therefore attaches a failure class to every failed attempt, and for graded outcomes like a refusal it stores that class in the row's `meta` or in `grade`.